**Following four values through a SPIRE setup for the Claude API**

Workload Identity Federation lets a workload trade a JWT-SVID, the signed token that carries its SPIFFE identity, for an Anthropic access token. Four values appear in more than one place in such a setup.

*The SPIFFE ID.* It travels in the token's `sub` claim, and the federation rule checks it with `match.subject_prefix`, for example `spiffe://prod.example.com/ns/inference/sa/worker`. The comparison treats the URI as opaque text. An exact ID works, a prefix ending in `*` works, and anything more intricate needs a Common Expression Language (CEL) `condition`.

*The audience.* The rule's `match.audience` is checked against the token's `aud`, which is the value requested at fetch time. The spiffe-helper sidecar requests it through its configuration. Python code that uses py-spiffe passes it as a set of strings:

```python
from spiffe import JwtSource

jwt_source = JwtSource()  # agent socket named by SPIFFE_ENDPOINT_SOCKET
token = jwt_source.fetch_svid(audience={"https://api.anthropic.com"}).token
```

*The issuer URL.* The token's `iss` claim is matched to the federation issuer's `issuer_url`. For an issuer in `inline` mode that comparison is the URL's only job, since Anthropic never tries to reach it. The keys are pasted in from the `keys` array that `curl https://oidc-discovery.prod.example.com/keys` returns.

*The rule ID.* The rule's `fdrl_...` identifier goes into the workload's `ANTHROPIC_FEDERATION_RULE_ID`. When spiffe-helper writes the token file, a Python client built as `anthropic.Anthropic()`, without a credentials argument, reads that variable along with `ANTHROPIC_IDENTITY_TOKEN_FILE`, `ANTHROPIC_ORGANIZATION_ID`, `ANTHROPIC_SERVICE_ACCOUNT_ID` and `ANTHROPIC_WORKSPACE_ID`. Calls to `client.messages.create(...)` are then written in the ordinary way.